A climbing gym's TypeScript app lets Claude move members between belay courses. When a coach refuses a move, the code pushes Claude's message back into the Claude API SDK tool runner (beta) and moves on, yet the member gets moved anyway.

Pushing only the assistant turn does not deny anything; the tools still run. To take over from the loop, meaning to answer the calls in place of the runner, push the assistant turn together with a user turn of results:

```typescript
runner.pushMessages(
  { role: "assistant", content: message.content },
  { role: "user", content: toolResults }
);
```

`message` is the assistant message the runner yielded before running tools. `toolResults` must hold a `tool_result` for every call in it, each with the matching `tool_use_id`. With every call answered, the functions don't run. Limit the number of turns as well. For human approval, a manual loop is the recommended design.